**What survives a Plugin rename**

When a member of a Claude Enterprise organization renames their own Plugin in claude.ai, the Plugins API shows a new lowercase identifier while the Plugin's `id` remains unchanged. An organization-owned Plugin never goes through this, because its identifier is set for its whole lifetime. Uniqueness of the identifier applies per plugin marketplace, the one named in `marketplace_id`. The field in question is the Plugin object's `name`. Neither Claude Console organizations nor organizations with HIPAA readiness enabled have access to the Plugins API.